# Should you remove the automatic copy in Claude Desktop on 3P?

Claude Desktop on third-party (3P) can automatically copy sessions stored on your computer under an earlier third-party configuration. The copy is listed under **Import history** in **Settings > Import & export**, with a **Remove** button. These questions help you decide whether to click it.

**Do you expect the copy to run again?** It will not. The copy runs once per computer, in the background soon after the app starts, and after **Remove** the app doesn't copy those items again later.

**Are these your only sessions?** They are copies. The original sessions stayed where they were, and sessions you had already imported under the new configuration were skipped by the automatic copy.

**Do you need the copied projects?** **Remove** deletes the copied sessions and the projects copied with them. In Claude Desktop 20.24353.0 or later, a project's memory notes are deleted with it, and a project is kept if you started a chat, a task, or a Code session in it.

**Are you trying to clear everything that arrived?** **Remove** will not do that. Copied scheduled tasks, live artifacts, designs, and slide decks all stay.

**Does a scheduled task rely on a copied project?** A task in the Claude tab continues to run after its project is removed, but it no longer has that project's description and memory. The task's page then has an **Unlink** button. Keep the copy if the task needs that context.